An operations dashboard for a logistics company routes Claude Managed Agents events by splitting each type at the dot. After the developer turns on incremental text, the router fails on two types with no dot in them. A check of the session's event history finds neither one.

Both observations are expected. Managed Agents event types follow a `{domain}.{action}` convention, as in `agent.message` or `session.status_idle`. The one exception is the pair `event_start` and `event_delta`, the events of live previews, which show assistant text while the model is still generating it. They are stream-only and never appear in `GET /v1/sessions/{id}/events`.

The router should test for `event_start` and `event_delta` by their full names before splitting on the dot. Any code that reads the history should take its text from the buffered `agent.message` events, since the preview events are absent there.